**The primary thread starts workflow runs**

The agent on a session's primary thread is the only one that starts workflow runs in Claude Managed Agents (beta). A workflow run is the execution of a program that runs many agents, each working in a session thread that the server creates. An agent working in one of those run threads can't start a run of its own. As a result, workflow runs don't nest.